**Holding the cache while a slow call runs**

Suppose an async tool call in the Claude Messages API runs longer than the prompt cache lives, and Claude has paused on it by calling the wait tool. Doing nothing means that the cache is gone when the wait ends. The remedy is to find the request that produced the wait call and repeat it ahead of expiry, this time with `max_tokens: 0`. Check first that the request qualifies, because that setting is ruled out for some requests.